**Richer node content for search and QA**

Search results and downstream QA draw on the text stored with a knowledge graph node, and a freshly assembled node has just one line, taken from the first document that mentioned it. For entities that show up across many documents (hub nodes), much more material exists. The Python pipeline in the Claude Cookbook knowledge graph guide gathers all mentions of such an entity, supplies its neighboring relations as context, and asks `claude-sonnet-5-5` to write a proper profile. This step is called entity summarization.